Key hash `acf4766b` points a verifier of the Access Transparency log (beta, Compliance API) to the log's `ml_dsa_65` key. This key signs checkpoints alongside the ECDSA key `1dff5fe4` from 2027-02-05. The `log_keys` array of `GET /v1/compliance/transparency_log/keys` includes it once it has started signing. Anthropic publishes its SHA-256 fingerprint as:

```text
acf4766bb0f726acbfadbd97c1234eaafdc2ff8442dbc7e56f4b8ac8528d336a
```